The interpretation check is step 1 of the workflow in the math-olympiad skill, from Anthropic's anthropics/claude-plugins-official repository. Before solving anything, Claude lists 2-3 readings of the problem and asks whether each is trivial. If one reading is easy and another hard, the hard one is almost certainly intended. Claude then states which interpretation it is solving and why. The skill cites the Aletheia case study, which found that 50 of 63 "technically correct" solutions were for the wrong interpretation, and notes that olympiad problems often have a trap easy reading.